A support agent that classifies tickets, searches a knowledge base, sets priority, routes them and drafts replies fills its history quickly. Yet it works iteratively and in sequence, one ticket barely depends on another, and what matters afterward is a completion record rather than full tool results. Finishing several tickets also creates a natural point to summarize. These traits led the Claude Cookbook, on November 24, 2025, to label ticket processing a perfect case for SDK-based context compaction via `compaction_control` in the Claude Agent Python SDK. Server-side compaction is its recommendation for Opus 4.6.